Unified Claude is the name that Anthropic's on-demand webinar "Unified Claude: What it means for admins" gives to the merging of Chat and Cowork. According to the webinar, the two are coming together into a single, simpler Claude experience, and that one experience spans three platforms: web, desktop, and mobile.